A price that appears in a social caption has two permitted origins: the value returned by the owner's connected storefront, or the approved content brief. Memory is never an acceptable one. The same step that sets this rule has Claude gather everything usable for filling a Canva template, namely the brief's text, product image URLs read from the storefront at pre-flight, photos already in Canva (found with `GET /v1/assets`) or on the owner's disk, and, on Enterprise, the brand kit's colors and fonts. That step belongs to the asset inventory stage of the canva-creator skill in Anthropic's small-business plugin.